The `environment_variable` credential type for Claude Managed Agents (beta) vaults is a poor match for clients that work on the secret locally. Such clients only ever handle an opaque placeholder, since the real value is substituted at egress. Two failure patterns result. A client that derives a request signature from the secret, as AWS SigV4 does, computes it from the placeholder and ends up with an invalid signature. A client that validates the credential's format at startup might reject the placeholder.